A Compliance Access Key with the `read:compliance_user_data` scope authenticates requests for local session transcripts (sessions on users' machines) in the Claude Compliance API, which offers these endpoints to Claude Enterprise organizations only. With cURL, the key goes in the `x-api-key` header:

```bash
curl --fail-with-body -sS \
  "https://api.anthropic.com/v1/compliance/apps/sessions/local/clls_01HxKpLmNoPqRsTuVwXyZaBc/messages" \
  -H "x-api-key: $ANTHROPIC_COMPLIANCE_ACCESS_KEY" \
  -H "anthropic-version: 2026-10-21"
```

The response has three top-level fields: a `session` envelope of type `compliance_local_session`, a paginated `data` array of `compliance_local_session_message` objects, and `next_page`.